A backend developer misses the claude.ai connectors that disappeared from Claude Code when his employer deployed `managed-mcp.json`, the file that gives administrators exclusive control over MCP servers. He hears about a key that restores them, puts it in his user settings, then in the project's settings, and nothing changes:

```json
{
  "allowAllClaudeAiMcps": true
}
```

The key is spelled correctly but sits in the wrong place. Claude Code reads `allowAllClaudeAiMcps` only from admin-controlled policy tiers: server-managed settings, an MDM-deployed plist or HKLM registry key, or a system `managed-settings.json` file. In user or project settings it has no effect, which means users cannot re-enable connectors that exclusive control suppressed.

His route is to ask the administrator, who can set the key in one of those tiers. Allowlists and denylists would still apply to the restored connectors.